The flashcards skill in Anthropic's law-student plugin includes a confidence discipline. Cards built from material the student provides take both question and answer from that material. Cards generated from Claude's own knowledge, with no source, must carry this flag whenever they state a rule Claude is not fully confident of:

```
[VERIFY: rule — confirm against source]
```

In areas Claude doesn't know well, the skill directs it to generate fewer cards rather than invent, on the reasoning "Better to have 8 good cards than 20 where 5 are wrong."